Did the freshly generated certificate authority (CA) sign the server certificate that the proxy will use? A Docker Compose operator answers that before going further with a setup-created CA replacement on a Claude Enterprise MCP tunnel, meaning one deployed with no supplied certificate. Only the result `OK` permits the next step, and any other result means that nothing gets revoked. The answer comes from `openssl verify`, run with `sudo` in the install's deployment directory:

```bash
sudo openssl verify -no-CApath -no-CAstore -CAfile data/ca.crt data/tls.crt
```